The `tres-erp-rule-suggestions` skill, which guides users through creating ERP accounting rules for crypto organizations as part of the TRES Finance plugin, has two prerequisites. Claude Code must be installed and working. A tres-finance MCP server must also be configured and connected to the target organization, and that server has to provide GraphQL access to the Tres Finance API.